Subpoena Response Tool is an artifact (an interactive tool used in Claude) that PwC built for the Claude for Legal gallery. It takes a team's precedents, standard objections and templates and turns them into automated, audit-ready first drafts. Anthropic describes the aim as letting lawyers focus on the complex issues while responding faster.